**Q: I have a vendor renewal call coming up and not much time. Is there a ready-made Claude workflow for getting prepared?**

Yes. Claude Academy has a use case called "Prep the vendor negotiation," an Operations task that runs in Claude Cowork and takes about 10 minutes. You give Cowork the contract you signed and the vendor's renewal proposal, along with your usage export and comparable quotes. It produces talking points, your leverage, and a redline summary, meaning a table of the material changes between the current agreement and the proposed one. The suggested prompt keeps the result to one page, so you can take it into the renewal call.